An algebraist reading a run folder finds that a worker built a counterexample to the one step the argument still lacked. His instinct is to add a hypothesis that rules out that kind of example and carry on. The `/math-proof:siege` skill, from the math-proof plugin for Claude Code, forbids its judge that move in rounds from ESC_ROUND on. When a result file refutes the missing statement exactly as stated, the judge may not rescue it merely by excluding the counterexample's class, unless a PROVED ledger entry already settles that class and the chain, the derivation of the goal, says so. Two options remain. The judge states a corrected missing statement and re-derives the chain for it in full, or it records the line as dead, naming the refuted statement and the file that refuted it, and builds the chain of the next most promising line.